**Plugin manifest descriptions are capped at 500 characters, so I can size my database column for the Claude Plugins API's version `description` at 500, correct?**

No, allow for more. The 500-character limit applies to `description` in an uploaded manifest, but the `description` on a `PluginVersion` object, as returned by Create Plugin Version for Claude Enterprise organizations, can be longer.

When a manifest takes its description from a `SKILL.md`, that text is cut to its first 500 characters. To account for this, the API compares the manifest's description with the skills in `components`. If it's the first 500 characters of exactly one distinct skill `description`, that skill's `description` is returned instead. The field is null when the manifest declares no description.